**On-call card: risk detection on our self-hosted Claude Managed Agents server**

Risk detection checks agent sessions, sends email about new high-risk ones, and can pause agents. Use this card when you're paged about its email or about a paused agent.

**Read first, restart later.** Search the server log before you restart anything.

Docker Compose:

```
docker compose logs migrate cma-server
```

Kubernetes:

```
kubectl -n cma-server logs -l anthropic.com/role=server --tail=-1 --prefix
```

Look for lines that contain the texts below. The `check-mail` command shows the mail errors too.

**`i/o timeout`, `connection refused`, or `lookup`.** Read the values of `mail.host` and `mail.port` and confirm that both are right. Next, confirm that our server can reach that host and port directly.

**`the certificate is not valid for the configured host`.** The value in `mail.host` isn't among the names on the mail server's certificate. Change `mail.host` to one that is.

**`the server answered 535`.** Correct `mail.username` or the mail password.

**After any of these fixes.** Restart the server, and then send a test email.

**Someone asks you to resume an agent.** If risk detection or an administrator paused it, nobody but an administrator can resume it, so pass the request on if you aren't one. When the agent's page has no **Resume**, check whether risk detection is off on the server. One possible cause is `risk_detection.serve` set to `false`. Warn the requester that an agent that still meets the automatic pause rule can be paused again by the next check.